**My MCP tool updates an issue's status, so it isn't read-only. Does that rule out marking it as safe to repeat in Claude Code?**

It doesn't. There are two `annotations` for this, and you set one of them to `true` in the tool's `tools/list` entry. `readOnlyHint` is for a tool that changes nothing. `idempotentHint` is for a tool that can change something, provided a second call with identical arguments is safe. If setting the same status twice is safe for your tool, use the second:

```json
{
  "name": "set_issue_status",
  "annotations": {
    "idempotentHint": true
  }
}
```

With the tool marked, Claude Code can repeat a call that was pending when a connection closed. It does so once, on a new connection, for HTTP servers and claude.ai connectors.